**Didn't requiring request association break a lot of existing MCP servers?**

The proposal expected minimal to no impact. SEP-2260 (created 2026-02-16), the Model Context Protocol proposal that tied `roots/list`, `sampling/createMessage` and `elicitation/create` to an originating client request, reported on a scan of GitHub. That scan found that all existing implementations already followed the pattern, with one exception: a repository owned by the SEP author, built around a contrived scenario.

The authors presented the rule as aligning the specification with practice. Common usage, such as sampling or elicitation within tool execution, resource reading and prompt handling, remained fully supported. The finding describes what the GitHub scan showed when the proposal was written.